**Q: I tried the `quickstart` tier of the knowledge wiki and now want `core`. I think I need to clear out the docs folder before fetching again. Is that right?**

Yes, empty `data_room/docs` first. In the knowledge-wiki quickstart (anthropics/claude-quickstarts), the build reads whatever is in that folder, and the fetch script stops if it finds another tier's files there. With the folder empty, fetch the new tier, which requires network access:

```bash
python3 fetch_data_room.py --tier=core
```

The `--tier` value selects the corpus, so another tier's name can replace `core`. The script leaves one `.txt` file per document in `data_room/docs/`. Expect 8 files for `core` (about 2.8 MB), 8 for `quickstart`, and 26 for `mini`.